**Decision guide: which Claude Cowork feature fits your account work?**

The Sales plugin for Claude Cowork bundles skills for account research, call prep, pipeline review and account health. Use the situations below to choose where to start.

**You want an account health rating and can add the Sales plugin.** Begin with its `/pipeline-review` skill. It ships alongside other customer success skills that are already structured to combine usage, tickets and sentiment into one call.

**Your admin manages plugins and Sales isn't available yet.** Go ahead without it. The plugin is optional for account tracking, and a plain prompt in Cowork works.

**You have a folder of call transcripts and want the patterns.** Choose `/call-summary` from the same plugin, which clusters the transcripts into themes and gives counts and quotes.

**The output is close but doesn't follow your standards.** Treat a plugin skill as a starting point. Either customize it with your own practices and expertise, or save the work you've done as a skill of your own. One prompt covers both routes:

```text
Make what we've done in this task so far into a skill, or edit the /pipeline-review skill with my feedback.
```

**You want summaries every week without asking each time.** Schedule the task, either by typing `/schedule` in the prompt or by opening Scheduled in the Cowork sidebar. This example covers your whole book, meaning all the accounts you manage:

```text
/schedule Every Monday at 7am, run /pipeline-review for each account in my book and write the summary to the matching health folder under Accounts. Roll up anything red into one digest at the top.
```